Suppose a 4-minute test run is in progress through async tools on the Claude Messages API, where a slow call is acknowledged at once and its outcome is delivered in a later result. Claude has finished its other work and has no news for the user. Repeatedly checking on the job, or closing the turn with an empty hand, would be the only moves left. The feature supplies a third one for exactly this moment: the wait tool, named `wait`, with type `wait_20261101`.